**Q: Setup is done and my env vars are exported. How do I smoke-test Claude Opus 5.6 from Python on Claude Platform on AWS, and is there anything to check first?**

Import `AnthropicAWS`, the beta SDK client for the platform, and send one message:

```python
from anthropic import AnthropicAWS

client = AnthropicAWS()

message = client.messages.create(
    model="claude-opus-5-6",
    max_tokens=1024,
    messages=[{"role": "user", "content": "Hello!"}],
)
print(message)
```

The client takes `AWS_REGION` and `ANTHROPIC_AWS_WORKSPACE_ID` from the environment.

One check applies to organizations with a Zero Data Retention (ZDR) arrangement: verify that it covers Claude Opus 5.6 before calling `claude-opus-5-6`. That model is a Covered Model, which requires 30-day data retention unless the organization qualifies to use it under ZDR. Your Anthropic account representative can tell you whether you qualify.